A postdoctoral researcher in a plant genetics lab spends much of her week cleaning data and hunting through databases, which leaves little time to think about her results. She already pays for Claude and asks whether help with real analyses would mean switching to a separate, specialized model.

It would not. Claude Science, an Anthropic product now in public beta, is not a new model. It runs on the Claude models already included in a user's plan. What it adds is a set of scientific skills and tools, along with connections to databases and computing resources, so that she can run full analyses with Claude. Anthropic presents Claude Science as a "research partner for rigorous science" that runs analyses, searches databases and traces every step from data wrangling to publication.